**Does a shorter Claude Enterprise retention period affect existing data?**

*Q: I'm the Primary Owner of our Claude Enterprise org and want to try shortening retention to 90 days. My understanding is that it only applies going forward, and that I could switch back if people complain. Safe to test?*

A: Please don't treat it as a test. When an Owner or Primary Owner modifies retention settings on a Claude Enterprise plan, any data that falls outside the new period is deleted immediately upon saving. With a 90-day setting, existing chats and projects whose last activity puts them beyond 90 days would be removed the moment you save. That deletion is permanent, so changing the setting back later will not restore anything. Warn your teams before you make the change.